**`claude-sonnet-5` and `claude-sonnet-5-5` as fallback targets**

`claude-sonnet-5` is a permitted fallback model for both Claude Sonnet 5.6 and Claude Sonnet 5.5, meaning it can appear in a `fallbacks` list or receive a retry that redeems fallback credit after either model declines a request. `claude-sonnet-5-5` is permitted for Claude Sonnet 5.6 only. Those are the complete sets: Claude Sonnet 5.6 has two options and Claude Sonnet 5.5 has one.